**I'm fairly new to this. We built a shopping agent on Anthropic's commerce-agents packages, and I want to know which shopping settings I have to be careful with so caching keeps working. Is there a list?**

There is. The commerce-prompt-caching skill in the commerce-builder plugin lists the `ShoppingAgentConfig` fields (in `shopping_agent/config.py`) that are prompt bytes, which means they get rendered into the static system text or the tool list. They are `domain_rules`, `domain_search_notes` and `enable_disclosures`, along with four system switches: `enable_cart`, `enable_orders`, `enable_policies` and `enable_fulfillment`. A change to any of them is a redeploy, and the next request misses the prompt cache. The shared `BaseAgentConfig` fields marked `(prompt)`, such as `brand_name`, behave the same way.